Three details go into a citation of product information in a clinical trial protocol: the date it was accessed, its version number and where it came from. They apply to documents such as a package insert, device labeling or the manufacturer's Investigator's Brochure (IB), all of which should be cited. The instruction appears under 11 References in FDA-Clinical-Protocol-Template.md, an asset of the clinical-trial-protocol skill in Anthropic's anthropics/healthcare repository.